**Is there anything in the database connection path to check before returning self-hosted Claude Managed Agents to an older release? We didn't change our pooler during the upgrade, as far as I know.**

Check the version and mode if the pooler is PgBouncer. Releases 0.18.0 and earlier can stall when they run behind PgBouncer 1.26 or later in transaction mode. If your target release is 0.18.0 or older and PgBouncer matches both conditions, leave transaction mode as part of the rollback. This change is made outside the old release's values files or Compose files, so restoring those files doesn't take care of it. Add it to your plan as a separate step.